**To save money in our IDE coding tool, I planned to drop effort low and have users confirm each step. Sensible for Claude Opus 4.8?**

Both moves run against the recommended setup. For the best mix of performance and token efficiency in a coding product on Claude Opus 4.8, do three things:

1. Set the effort parameter, which trades capability for speed and cost, to `xhigh` or `high`.
2. Add autonomous features, such as an auto mode.
3. Cut down the number of human interactions your users must make.

Step-by-step confirmation is costly because Claude Opus 4.8 reasons more after user turns, which makes interactive sessions tend to use more tokens. When you remove those check-ins, make sure the first human turn spells out the task, intent, and relevant constraints.